# Code review: width handling in a Claude Code status line script

Claude Code passes a status line script JSON session data on stdin and shows whatever the script writes to stdout in a bar at the bottom of the interface. The author of this Bash script has `"padding": 2` in the `statusLine` setting and reports that the line ends in `…`.

```bash
#!/bin/bash
input=$(cat)
DIR=$(echo "$input" | jq -r '.workspace.current_dir')
NAME=${DIR##*/}
max_width=$(stty size | cut -d' ' -f2)
echo "📁 ${NAME:0:$((max_width - 2))}"
```

**Input and output: fine.** Reading stdin with `cat` and printing with `echo` is what Claude Code expects.

**`stty size`: replace it.** The script isn't connected to the terminal, so asking the terminal directly can fail. Claude Code supplies the width in the `COLUMNS` environment variable and the height in `LINES`, updated with each run of the script.

**No margin: add one.** Claude Code puts its own spacing on each side, so the line has to be at least four columns narrower than the terminal to avoid being cut off. `max_width=$((COLUMNS - 4))` gives 76 in an 80-column terminal. Because `padding` is set, twice its value comes off too, which leaves 72 here.

**Prefix width: off by one.** The `- 2` treats 📁 as one column plus a space. An emoji like this counts as two columns, so the prefix is three wide.

Suggested replacement for the last two lines:

```bash
padding=2
max_width=$((COLUMNS - 4 - 2 * padding))
echo "📁 ${NAME:0:$((max_width - 3))}"
```